**Read the whole reference before touching a Word file**

Before writing any code for a Word document, Claude is told to read a complete reference file under the label "MANDATORY - READ ENTIRE FILE", and never to limit the range it reads. For a new document, that means roughly 500 lines of syntax, critical formatting rules and best practices in `docx-js.md`. For an edit, it means roughly 600 lines on the Python Document library's API and XML patterns in `ooxml.md`. The rule is step 1 of both workflows in the docx skill of Anthropic's claude-agent-sdk-demos repository.